**Which field goes in quotation marks?**

A newsletter tool wants to print Claude's answer with verbatim quotes underneath. Quoting the answer's own wording would be a mistake, because a phrase like "the sky is blue" is Claude's rendering of the claim, fitted into its sentence. The document's actual words, "The sky is blue.", come back separately with each citation, and they are excluded from the output token count. In a Claude API response with citations enabled, the phrasing is the block's `text` field and the verbatim passage is the citation's `cited_text` field.